An agricultural cooperative runs a crop-planning assistant for its agronomists and hopes to open it to independent farms next season. Its developer assumes that any Claude Console organization can join the safeguards beta and extend it to those farms.

Enterprise Frontier Safeguards (EFS), in beta on Claude Platform, has three limits that affect this plan. Only eligible organizations can get it, so if Anthropic hasn't approved the cooperative's organization, the cooperative must apply first. An organization with HIPAA readiness turned on can't get EFS at all, so the developer should confirm that setting is off in the organization being enrolled. Finally, EFS is for the organization's internal use only. Covering the agronomists fits that rule, while serving outside farms requires Anthropic to approve the company to offer EFS to its customers.